**I keep updating a Claude Code plugin to clear the note that its packages `were not installed, because ...`, and it never goes away. Shouldn't an update reinstall dependencies?**

Not for this note. It means the dependency install can't run for that plugin, and updating doesn't install the packages while the reason stands. The text after "because" names the reason, such as a Yarn, pnpm, or `bun.lockb` lockfile, or a lockfile whose package manager isn't installed on your computer.

The fix follows from that reason. When it's the lockfile, the plugin's author has to replace it. When it's a missing package manager, install that package manager and then update the plugin. Meanwhile the plugin loads, though the parts needing those packages may not work.